Volunteers at a community radio station want a listener chart on request, and a server they trust already has a tool that draws one.

The MCP connector (beta) lets the Messages API call that Model Context Protocol (MCP) server, and the `mcp-client-2026-11-21` header brings images back. In the Python SDK, the toolset's `mcp_server_name` must match the server's `name`. Replace the URL and token with the station's own.

```python
import anthropic

client = anthropic.Anthropic()

response = client.beta.messages.create(
    model="claude-opus-5-6",
    max_tokens=4096,
    messages=[{"role": "user", "content": "Chart our listeners by show."}],
    mcp_servers=[
        {
            "type": "url",
            "url": "https://example-server.modelcontextprotocol.io/sse",
            "name": "example-mcp",
            "authorization_token": "YOUR_TOKEN",
        }
    ],
    tools=[{"type": "mcp_toolset", "mcp_server_name": "example-mcp"}],
    betas=["mcp-client-2026-11-21"],
)
```

Send no other `mcp-client` header. Trust matters because images reach Claude before any station code sees them and can carry steering text. The API can leave an image out, so check block types.